**`auto_raise` inside `spend_summary`**

`auto_raise` is an object nested in `spend_summary` in the example response of the Claude API's Get Spend Limit Increase Request endpoint. The example fills it with three fields: `expires_at`, which is a timestamp; `reverts_to`, an object with an `amount` string and a `type` of `"amount"`; and `spend_limit_increase_request_id`.

```json
"auto_raise": {
  "expires_at": "2019-12-27T18:11:19.117Z",
  "reverts_to": {
    "amount": "50000",
    "type": "amount"
  },
  "spend_limit_increase_request_id": "spend_limit_increase_request_id"
}
```